A translation agency's vendor asked it to apply to Anthropic so that its requests through the vendor's Claude-based tool could run without data retention. The developer's page now indicates that the program terms aren't available to the agency, and she expects to cancel the project.

She may not have to. In Anthropic's Verification Portal, **You're approved** with **Set up organizations** means the terms of Enterprise Frontier Safeguards (EFS, in beta) aren't open to the company. The data retention exemption is separate and involves accepting no terms. It lets Covered Models, the models that require data retention, run under the vendor's Legacy zero data retention (Legacy ZDR). It applies only if the vendor has Legacy ZDR and has completed its own steps with Anthropic, and it excludes Cyber Verification Program requests. She tells the vendor about the approval and asks when it has moved the agency's requests.